At a hotel chain, an engineer named Leila is building a front-desk helper for Zoom chat. Its messages should carry the helper's own identity and not any employee's name. She needs to know how it authenticates and where it posts.

The Zoom Chatbot API, the bot-type integration, fits. The `build-zoom-team-chat-app` skill in the Zoom plugin for Claude says that this API sends messages as the bot and requires the Client Credentials (`client_credentials`) grant. Its scope, `imchat:bot`, is added automatically.

Leila first requests a token with her app's Client ID and Client Secret:

```javascript
const credentials = Buffer.from(
  `${CLIENT_ID}:${CLIENT_SECRET}`
).toString('base64');

const response = await fetch('https://zoom.us/oauth/token', {
  method: 'POST',
  headers: {
    'Authorization': `Basic ${credentials}`,
    'Content-Type': 'application/x-www-form-urlencoded'
  },
  body: 'grant_type=client_credentials'
});
```

She reads `access_token` from the JSON response and sends it as a bearer token on `POST https://api.zoom.us/v2/im/chat/messages`.